**`get_alerts` in the Go MCP weather server**

`get_alerts` is the alerts tool of the Go weather server in the Model Context Protocol (MCP) tutorial. It takes a two-letter US state code, converts it to uppercase, and requests `https://api.weather.gov/alerts/active/area/{state}`. Each alert is formatted with five fields: event, area, severity, description and instructions. Empty fields get fallback text, such as "Unknown", through `cmp.Or`. The constant `NWSAPIBase` below holds `https://api.weather.gov`.

```go
stateCode := strings.ToUpper(input.State)
alertsURL := fmt.Sprintf("%s/alerts/active/area/%s", NWSAPIBase, stateCode)
```